`CLAUDE.md`, the project instruction file for Claude Code, is best treated as a living onboarding doc, not a spec. Four moments call for an update:

- **After `/init`**, the command that drafts the file: review once to clean it up.
- **When Claude gets something wrong twice**: a rule is missing, so add one line.
- **When conventions change**, such as a new framework, test runner or set of lint rules.
- **A quarterly skim**: delete anything stale, since outdated instructions are worse than none.